**Q: How big did Base44 get, and how fast?**

Anthropic's Base44 case study reports that the app-building platform grew to more than 2 million users globally in under six months. Base44 turns natural language descriptions into working applications for people who don't write code. Over that stretch of growth, Claude served as what the case study calls the platform's "creative center" for planning and UI (user interface) work. The Base44 team had selected Claude Sonnet as the default model for that role, and the case study credits Claude with maintaining consistent quality at scale.